**Q: Why does `state == "enabled"` never match on my telemetry destination?**

I retrieve it from the Claude API and compare `state` as a plain string. I also expected `workspaces` to be a list.

**A:** Both fields are objects. In the example response of Retrieve a Telemetry Destination (`GET /v1/organizations/telemetry_destinations/{destination_id}`), which reads an organization's OpenTelemetry export destination, `state` and `workspaces` each carry a `type` key. The array among these fields is `header_names`, which holds strings:

```json
"header_names": [
  "string"
],
"state": {
  "type": "enabled"
},
"workspaces": {
  "type": "all"
}
```

Compare `state.type` with `"enabled"` instead of comparing `state` itself, and read `workspaces.type` in the same way, where the example value is `"all"`.